Making a contract mismatch between frontend and backend "impossible at compile time" is the effect that the Canopy build plan claims for having both sides import their types from one place. That place holds the Zod schemas for every request and response type, treated as the single source of truth. In the plan, found at `prompts/canopy/BUILD_PLAN.md` in Anthropic's archived re:Invent 2025 coding agent demo, it is the `shared/` directory, a package with the entry point `src/index.ts` and the name `@canopy/shared`:

```json
{ "name": "@canopy/shared", "main": "src/index.ts" }
```